Wedding planners use a TypeScript app that drafts vendor emails with Claude. Its developer keeps a homemade wrapper that logs the start and end of every request, and she is tired of updating it each time a new call is added.

OpenTelemetry tracing in the Anthropic TypeScript SDK does that recording for her: the SDK can emit a span, a record of one operation, for each request that it sends. She first brings the SDK to its latest version:

```bash
npm install @anthropic-ai/sdk@latest
```

Because the app doesn't use the OpenTelemetry SDK yet, she also installs four packages, which set it up with a console exporter for printing spans:

```bash
npm install @opentelemetry/api @opentelemetry/sdk-trace @opentelemetry/context-async-hooks @opentelemetry/core
```

An app that already uses the OpenTelemetry SDK skips the second command. Registering a tracer provider, the object that creates spans, comes next.